# A conversation about one GET route that Viewer cannot call

Priya and Tomás maintain self-hosted sandbox workers on Claude Models on Google Cloud (Anthropic managed). The workers take work items from an environment's queue and run agent sessions.

**Tomás:** My script runs as `roles/claude.viewer`. It reads `/v1/environments/{environment_id}/work` without trouble, but `/work/poll` returns HTTP 403. Both are GET requests.

**Priya:** Google Cloud IAM checks the permission assigned to each route. Looking at the queue takes only `environments.get`, which Viewer has. That gives you `GET /v1/environments/{environment_id}/work`, `GET /v1/environments/{environment_id}/work/stats` and `GET /v1/environments/{environment_id}/work/{work_id}`.

**Tomás:** And polling?

**Priya:** `GET /v1/environments/{environment_id}/work/poll` is a worker action, so it needs `environments.processWork`. That permission covers four more actions: updating an item with `POST /v1/environments/{environment_id}/work/{work_id}`, and posting to the item's `/ack`, `/heartbeat` and `/stop` routes to acknowledge it, send heartbeats for it and stop it. Only User and Admin hold it.

**Tomás:** I only wanted to check the queue. I'll drop the poll call and use `/work/stats`.

**Priya:** Then Viewer is sufficient. If the script ever becomes a real worker, move it to `roles/claude.user` or `roles/claude.admin`, since each contains everything a worker needs. Viewer is missing `environments.processWork` and also `sessions.update`.

**Tomás:** So Viewer limits the script to queue data?

**Priya:** No. The role bundles every `get` and `list` permission on workspace resources, `sessions.get` among them. Anyone running your script's identity can read the complete event history of every session, plus event streams, session resources and threads. Keep that in mind when you decide who shares it.